**Capping spend on a Claude Managed Agents session**

The string `"2500"` means $25.00 and `"500"` means $5, because the cap is written in whole US cents, with `USD` as the sole currency. What counts against it is the public list cost of tokens, web searches and running time; a contracted price is not used. Since the comparison is made between model requests, whatever request is in flight may push the total past the limit. The cap must be supplied at session creation, through the optional Claude Managed Agents `budget` field:

```json
{"type":"limit","max_list_cost":{"amount":"2500","currency":"USD"}}
```